An SRE who troubleshoots an incident with Claude Code, or a sales engineer who uses it to generate sample data for a live demo, gets work done faster without ever opening a pull request. PR counts miss such sessions, and Anthropic says logging user prompts helps reveal them. Claude Code telemetry does not record prompts automatically, given their potentially sensitive content, so user prompt logging requires an explicit opt-in.